A developer is wiring up a review-reply tool for a coffee roaster named Sam. She needs one reusable prompt for Claude on Claude Platform that shows Sam's past replies and accepts a different review on each run.

A prompt with examples fits, laid out like this after the description of Sam's style:

```text
Each example shows a review and the reply Sam posted. Match Sam's
voice and length.

<examples>
<example>
Product: Kenya AA, ground
Rating: 4 out of 5
Review: Great coffee, but it took nine days to get here.

Nine days is too long. Sorry. Glad the Kenya held up.
Sam
</example>
...
</examples>

Write the reply to this review:

{review}
```

The opening line says what the examples are and what to match. Each `<example>` holds the input message first, with the desired reply after a blank line, and `<examples>` wraps the set. The dots stand for more examples. Her app replaces `{review}` with the new review.